Searching the Claude SDK for a "log in" call, a developer building a school-timetable agent comes up empty. He wants the agent, on Claude Managed Agents, to use a calendar vendor's OAuth-protected MCP server and assumed that the first sign-in would be handled for him.

The work is split in two. Obtaining the initial access and refresh tokens is the developer's job, and the method depends on the MCP server, so the vendor's own documentation is the place to look. Once he has the tokens, he stores them in a vault, Anthropic's managed credential store, by calling `client.beta.vaults.credentials.create(...)` with an `mcp_oauth` credential: `access_token` under `auth`, and `refresh_token` in the `refresh` block beside `client_id`, `token_endpoint` and `token_endpoint_auth`.

Renewal from that point is Anthropic's part. It auto-refreshes the token through `refresh.token_endpoint`, so he writes no refresh loop.